The `anthropic_telemetry_destination` resource of the Anthropic Terraform provider, an OpenTelemetry export destination, takes six arguments. `endpoint_url` and `workspaces` are required. The optional ones are `display_name`, a human-readable name of 1 to 255 characters, plus `headers_wo`, `headers_wo_version` and `traces`. The documented example sets only the required pair, with a placeholder URL:

```terraform
resource "anthropic_telemetry_destination" "example_telemetry_destination" {
  endpoint_url = "https://gateway.example.com"
  workspaces   = { all = {} }
}
```